**I assumed a meeting bot built on the Zoom Windows Meeting SDK would join with both camera and audio switched off. Is that what the Zoom plugin's example does?**

It turns off only the video. In the join example from the Zoom plugin's Windows Meeting SDK guide, the `JoinParam4WithoutLogin` struct (the parameters for joining without a login, named `param` in the code) gets these two settings:

```cpp
param.isVideoOff = true;   // Bot typically joins with video off
param.isAudioOff = false;  // But audio on to hear
```

The guide's reasoning, given in those comments, is that a bot usually has its video off when it joins but keeps audio on so that it can hear the meeting.